**`GOPRIVATE` and Allowed domains for Go modules in Claude Code cloud environments**

Go's `GOPRIVATE` variable and the cloud environment's **Allowed domains** field together fix a Go module that fails to download in an Anthropic-hosted Claude Code cloud environment with **Limited** network access. Put the module's host, such as `go.example.com`, in both places so that Go skips the Go module proxy. One warning applies: for hosts listed in `GOPRIVATE`, Go also skips `sum.golang.org` verification, so list only hosts you trust.